Imagine an insurer's chatbot on Claude Opus 5.6 that retrieves policy information, calls a quote tool and carries a long prompt, with customers waiting too long for replies. The first adjustment is a lower effort level. Should retrieval-augmented generation (RAG), tool use or prompt length continue to make answers too slow, change the model. The one to try is Claude Haiku 5.5, whose fastest setting is `low` effort, a good fit for chat and for short tasks involving tools.